One general rule plus a list of exceptions: that is how Claude Managed Agents (beta, header `managed-agents-2026-04-01`) describes the state of an agent's toolset. A rule that should cover every tool is written once, in a JSON object. A deviation that concerns a single tool, such as disabling `bash`, is written as an element of a JSON array and names that tool. The object is called `default_config` and the array is called `configs`. Both sit inside the `agent_toolset_20260401` entry of the agent's `tools` array.